Yuki heads platform engineering and is an Admin on Claude Enterprise. She has been polling developers in a chat channel to learn who ships code with Claude Code and which MCP servers they rely on.

Analytics > Claude Code, part of usage analytics for Team and Enterprise plans, reports this across the organization in three tabs: Productivity, Usage and Value. Productivity shows PRs (pull requests) and lines of code with Claude Code, adoption, total PRs per user, suggestion accept rate, lines of code accepted, and a leaderboard with an option to export users. Usage shows users with skills, known MCP servers, top skills, top MCP servers, tool usage, feature adoption and sessions by agent type, and its data refreshes daily. Yuki uses the Productivity leaderboard for her first question and top MCP servers on the Usage tab for her second.